# Worked example: detaching MCP servers from an existing session

A developer has a session in Managed Agents (beta, Claude API) whose agent lists one MCP server, `example-mcp`. The goal is to empty the session's MCP server list through Update Session, `POST /v1/sessions/{session_id}`.

**Eligibility.** The `agent` body parameter works only on a session created from an agent or deployment reference, and only while that session is not running. This one was created from an agent reference and has status `idle`. The change is also in scope, since `mcp_servers` and `tools` are the only two parts of the agent configuration that can be updated mid-session.

**The body.**

```json
{"agent": {"mcp_servers": []}}
```

The array sent in `mcp_servers` (of `BetaManagedAgentsURLMCPServerParams` entries) takes the place of the old list entirely, so an empty one clears it. The `tools` field is absent, and an omitted list is preserved.

**A variation.** Suppose the developer later wants one more tool. The `tools` array obeys the same full-replacement rule, so sending only the new entry would drop the existing ones. The request has to list every tool that the session should have afterwards, each as `BetaManagedAgentsAgentToolset20260401Params`, `BetaManagedAgentsMCPToolsetParams` or `BetaManagedAgentsCustomToolParams`. Sending `"tools": []` would clear the tool list.

**Verification.** A successful call answers with HTTP 200 and a `BetaManagedAgentsSession` object. Its `agent` field shows the `mcp_servers` and `tools` lists to inspect. Other fields in the object include `status`, `resources`, `async_tools`, `environment_id`, `outcome_evaluations` and `stats`.